Freelancer Ines pays for a Max plan, so she is puzzled when Claude Code reports `Credit balance is too low`. Months ago she put an API key in her shell profile for a side project and forgot about it.

That key is the likely cause. On a Pro, Max, Ultra, Team, or Enterprise plan, an approved `ANTHROPIC_API_KEY` in the environment routes Claude Code's requests through that key instead of the subscription. To get back onto her plan, Ines should:

1. Run `/status` and check the `API key` row.
2. Unset `ANTHROPIC_API_KEY` in the current shell.
3. Remove it from her shell profile.
4. Relaunch `claude`.
5. Run `/login` if she hasn't signed in with her subscription yet.